In-depth security reviews, hardening and monitoring used to call for specialized expertise. Anthropic expects improved agents to put that work within reach of any engineer, while noting that consulting specialists and thinking about security remain necessary. The forecast is listed as "Security knowledge becomes democratized" among the Trend 8 predictions of Anthropic's 2026 Agentic Coding Trends Report.